`organization_role` sets the role of a Workload Identity Federation (WIF) service account created through the Claude Admin API, and the value to send is `developer`. A service account is the non-human identity that a federated token acts as, and its ID begins with `svac_`. The create response is the new account, with `"type": "service_account"` alongside fields such as `id`, `name`, and `created_at`. In the Python SDK, with an `org:admin` token:

```python
client = anthropic.Anthropic()

service_account = client.organization.service_accounts.create(
    name="inference-worker", organization_role="developer"
)
```